A rates strategist at a small asset manager has a Monday meeting and wants to know whether the euro interest rate swap market offers any trades worth proposing. She would like to see swap rates next to government yields and market-implied inflation without pulling each dataset separately.

The `/analyze-swap-curve` command covers this job. It belongs to the LSEG Financial Analytics Plugin, a partner-built plugin in the anthropics/financial-services GitHub repository. The command builds and analyzes the interest rate swap curve, overlays government yields and inflation breakevens on it, and identifies curve trade opportunities. Like the plugin's other commands, it chains several LSEG tool calls into one analysis, so she does not have to call each tool one at a time. She starts it with a currency and, if she likes, a reference rate index:

```
/analyze-swap-curve EUR ESTR
```